`https://api.zoom.us/v2/aiservices/scribe/transcribe` is the Zoom Scribe endpoint that the Zoom plugin's Fast Mode Node Example calls for synchronous transcription. The example, a Node.js proxy in Anthropic's knowledge-work-plugins repository, sends its requests there with the POST method. Each one carries a JSON Web Token (JWT) in an `Authorization` header, written as the word `Bearer` followed by the token. The multipart call looks like this:

```js
response = await fetch('https://api.zoom.us/v2/aiservices/scribe/transcribe', {
  method: 'POST',
  headers: { Authorization: `Bearer ${token}` },
  body: form,
});
```